**Q: Zoom plugin, `start` skill: where do MCP requests go, and where do broken integrations go?**

Each has its own row in the routing table, which is the list in the `start` skill that matches a user's goal to another skill in the partner-built Zoom plugin for Claude (anthropics/knowledge-work-plugins). When someone wants to use Zoom-hosted MCP for AI workflows, the table points to `setup-zoom-mcp`. When someone wants to debug a broken integration, it points to `debug-zoom`. Note the names: `setup-zoom-mcp` is the routing destination, while `zoom-mcp` is a supporting reference that Claude consults only after a workflow has been chosen.